Ingrid administers her agency's Claude organization, whose staff use the Outlook add-in with a direct connection to Anthropic. Several account managers gave Claude standing permission for a connected tool, and she would like them to look at each action before it runs.

When Claude for Outlook connects directly to Anthropic, the Claude organization's admins can remove the "Always allow" button from connector approval cards. The removal can cover every connector, a single connector, or only some of a connector's tools, so Ingrid can target just the tools that concern her.

Affected cards then read "Your organization requires approval each time this tool is used." The restriction overrides earlier choices: Claude asks every time, even for an account manager who previously selected "Always allow" for that connector. Staff who suddenly see prompts again can identify the cause from that sentence on the card.